Unpausing does two things to a paused scheduled deployment, the Claude Managed Agents (beta) resource that starts agent sessions on a cron schedule. It clears `paused_reason`, and it resumes the schedule from the next scheduled occurrence. Triggers that would have fired during the pause are not backfilled, so they never produce sessions. The Python SDK call takes the deployment's ID:

```python
client.beta.deployments.unpause(deployment.id)
```